# Being signed in to an Enterprise Admin Console organization from Claude Code

An organization can manage Claude Code in the terminal and in VS Code from the Enterprise Admin Console. Its settings take effect when a developer signs in to the organization, and the sign-in covers the whole computer. Whichever project is open, each terminal or VS Code session uses the organization's provider and settings. Four things aren't available during that time: Remote Control, cloud sessions, voice mode, and connectors from the developer's claude.ai account.

Individual console settings can narrow things further. With **Allow local MCP servers** turned off, Claude Code may report `Your organization blocks MCP servers that run on this computer`, the `/mcp` command may show `limited by your admin`, and an attempt to add a local server with `claude mcp add` fails with `not allowed by enterprise policy`.

When usage analytics is on, the signed-in state is visible to administrators. Anthropic records each download of the console settings, which Claude Code makes at sign-in, at each start, and hourly while a session stays open. Each record holds the Claude account ID, the time, and the Claude Code version, and administrators can view it beside the developer's name and email.

The sign-in expires after at most about a month. Once Claude Code announces that the organization sign-in has ended, the developer runs `claude auth login` again. Organizations with a gateway or cloud sign-in need that step repeated as well, through `/login` or `claude auth login --organization-gateway`.

A developer can also leave by choice:

```text
claude auth login
claude auth logout
```

The first command restores the developer's own account when they select it, and the second signs out of everything. VS Code users run them in a terminal.